Members with `eu.example.com` addresses generate no new account-level entries (such as `trusted_device_enrolled`) in the Compliance API Activity Feed if the parent organization has verified only `example.com`, because every subdomain counts on its own. Members on `gmail.com` cannot be covered, as that domain is not one the organization can verify. For a domain it can verify, coverage starts from that moment and past activity is not added. The step that turns on recording is domain verification.